Knowing when to stop reading a single subagent's stream takes two steps in Claude Managed Agents (beta): notice that the thread has gone idle, then find out why. Idle doesn't always mean finished, since the thread could be paused at the shared session budget (`budget_reached`). The reason is in `stop_reason`, to be handled the same way as on the session-level `session.status_idle` event. On the per-thread stream, `GET /v1/sessions/{sid}/threads/{tid}/stream`, the event to break on is `session.thread_status_idle`.